**Q: I'm new to plugins and mostly want help with my to-do list. Am I right that Craft has tools specifically for tasks when it's added to Claude?**

Yes. Craft, the "Notes & second brain" plugin on the Claude Marketplace, lists four tools devoted to tasks: `tasks_get`, `tasks_add`, `tasks_update` and `tasks_delete`. Their names cover getting, adding, updating and deleting tasks. These four are part of a total of 24 tools that the plugin lists. Task handling also appears in the listing's description, which says users can manage tasks directly from Claude and names tracking to-dos as one use of the persistent workspace that Craft gives Claude.